# How to fix a failed CMEK verification on Google Cloud KMS or Azure Key Vault

Anthropic runs a check on your customer-managed encryption key (CMEK), and three actions trigger that same check: **Verify** in the Claude Console, **Add** on claude.ai, and the Admin API's validate call. The Claude Console reports a failure as **Connection failed**. Whichever of the three you used, go through the causes for the service that holds the key.

## Google Cloud KMS

1. Inspect the key's organization label. Its value must be your Anthropic organization ID in lowercase.
2. Confirm that the key's primary version is enabled. A disabled or destroyed version fails the check.
3. Print the grants on the key and look for Anthropic's service account:

```bash
gcloud kms keys get-iam-policy <your-key-name> \
  --project=<your-project-id> \
  --location=<region> \
  --keyring=<your-keyring-name>
```

4. Check whether domain restricted sharing applies. This organization policy blocks the grant to Anthropic's service account, and the fix is to add an exception.

## Azure Key Vault

1. Look for the organization tag on the key's current version, and correct it if it's wrong.
2. Check the key type. An unsupported type fails, and so does an AES key shorter than 256 bits. In either case, create a key of a supported type and add that key instead.
3. If you just made the role assignment, wait and try again. A new one can take a few minutes to come into effect.
4. Compare the vault's network rules with the vault settings Anthropic needs, because those rules can block Anthropic.